Building a rename form for his IT team, Luca needs validation rules for the label on each set of access that Claude uses in Slack. He had planned a duplicate check and a multi-line text box.

The sets are Claude Tag Bundles, and the label is the `display_name` body parameter of Update Bundle, `POST /v1/organizations/claude_tag/bundles/{bundle_id}`, in the Claude API's beta Claude Tag organization API. It is an optional string: a single line, not blank, of up to 200 bytes (UTF-8). Another Bundle can have the same name, so the API does not require uniqueness.

```json
{
  "display_name": "Help Desk Tools"
}
```

Luca switches to a one-line input, rejects blank entries, and measures length in UTF-8 bytes. Because names can repeat, his form identifies each Bundle by its `capp_` identifier. Omitting `display_name` leaves the name as it was.